If a CITE-seq dataset arrives as an `.h5mu` file, it is in MuData format, and its RNA and protein parts have to be pulled into separate objects before preparation for totalVI. The keys `'rna'` and `'protein'` select the two modalities, and each is copied.

```python
mdata = md.read_h5mu("cite_seq.h5mu")
adata_rna = mdata['rna'].copy()
adata_protein = mdata['protein'].copy()
```

With `mudata` imported as `md`, the loader that the scvi-tools skill of Anthropic's Bio-Research plugin uses for this in `citeseq_totalvi.md` is `md.read_h5mu()`.